Cloud account linking connects an AWS account, a Google Cloud project, or an Azure subscription to an Anthropic organization in three parts. First, you identify the account in the Verification Portal. Next, an admin of that cloud account runs a short setup inside the cloud to grant verification access. Last, you verify. Once the linked cloud account exists, neither unlinking it nor moving it to a different organization is something you can do on your own.